Two administrators at a logistics firm disagree about the Claude app. Jun wants downloaded fixes installed within a day. Helga wants to hold every update back for a full week and plans to enter 168 hours somewhere.

The Claude Desktop key `autoUpdaterEnforcementHours` serves Jun's goal only. By default, the app forces a restart if a downloaded update isn't installed 72 hours after the download; this period is the enforcement window. The key shortens that window and accepts 1 to 72 hours, so Jun can set it to `24`. Values above 72 are rejected, which rules out Helga's 168.

The key also doesn't delay an update, which usually installs sooner than the window ends. Jun should know one side effect: with the key set, the restart comes as soon as the window ends, without waiting for a pause in user activity.